**I believed a compaction block was tied to the exact model and tools that created it, so switching would get it rejected. True?**

No. The Claude API keeps accepting the block (compaction is in beta, `compact-2026-09-04`) when a later request uses a different `system`, different `tools`, or another model that supports on-demand compaction.

What's at risk is the thinking in kept turns, the turns that follow the block. Such a switch can invalidate it. The same split holds for any preserved-thinking condition you break: the block is still accepted on later requests, and the kept thinking is what fails, on the first later request that sends it. To change `system` or `tools` with no kept thinking at stake, compact the whole conversation first so no turns are kept.